A ski resort's developer wants Claude in Slack to read lift reports but nothing else on the operations site. The report URL ends in `/reports?kind=lifts`, so she writes a rule containing `kind=lifts`, and it never matches.

The Claude Tag API (beta, Claude Enterprise organizations only) selects requests with a Bundle's domain entries, which allow or block traffic to hosts. Every item in an entry's `match.path_patterns` list is an RE2 regular expression. It is tested against the decoded path of the request, and the query string is not part of that comparison, so `kind=lifts` is invisible to it. She can filter only on the path itself. This body for `POST /domains` allows paths under `/reports/lifts/`, if the site serves them there:

```json
{
  "match": {
    "hosts": ["example.com"],
    "path_patterns": ["^/reports/lifts/"]
  },
  "action": {"type": "allow"}
}
```